**A conversation about why the eval's cost numbers look high**

Two engineers are comparing Claude models at several effort levels, running each model-and-effort pairing (a "cell") through their eval.

*Junior:* The cost per case in this walk is above what I expected production to pay. Is the new model just expensive?

*Senior:* Treat those readings as cache-cold. The prompt cache is per-model, and on the Messages API the top-level effort shapes the rendered prompt. You can't count on one cell reusing what another cell cached, even when only effort differs. Production will be cheaper than the walk by the cache rate.

*Junior:* What do I do about it?

*Senior:* Either warm each cell before taking the reading, or keep the readings and annotate them as cold. A nonzero `cache_read_input_tokens` in the responses is part of the basic cache health check.

*Junior:* To save time, I raised effort halfway through one conversation and compared the turns before and after.

*Senior:* That contaminates the measurement. Changing top-level effort mid-conversation can invalidate all or part of the cache. A raw-API probe on a current top-tier model re-billed the full prefix on 3 of 3 effort switches and on none of 9 same-effort continuations. That invalidation noise lands in the effort arm's numbers, so hold effort constant for the whole of any session you are costing.

*Junior:* I've heard there's a per-message form of effort.

*Senior:* It keeps the cache on the models and `thinking` settings that accept it. The rule for measured sessions is still fixed effort.

*Junior:* Then which figure goes in the comparison table?

*Senior:* Lead with ratios between cells computed on the same billing basis. They are more robust than absolute cost figures.